**Q: I allocated seats to an organization in the Claude for government tenant admin portal. Do I now pick the individual users who get them?**

That step belongs to the organization's owners. The work in Claude for government is split in two. As tenant administrator, you divide a billing account's seat pool among its organizations on the **Seats** page. After that, each organization's owners assign seat tiers to their users. They have two ways to do it: one user at a time, or by directory group. So if a specific person needs a particular seat tier, make sure the organization holds seats on that tier, then point the request to that organization's owners.